A one-time usage credit was offered to advisory firms that requested a new Enterprise license from Anthropic before the end of September 2026. Firms lacking a license were told to submit the request by form and that someone from Anthropic's team would follow up. The credit was meant to help them begin using the advisor plugin, and the offer appeared in the September 14, 2026 article announcing Claude for Financial Advisors.